Over a weekend, a startup founder named Deshawn invents an entirely new way for agents and servers to interact. No one else uses it yet. He wants it written into the Model Context Protocol (MCP) specification so that adoption will follow.

That order is the reverse of the MCP design principle "standardization over innovation." MCP standardizes patterns that have already proven valuable. It looks for conventions that work across multiple implementations and codifies them, and it avoids inventing new paradigms in the hope that they will be adopted. An idea with a single implementation and no track record does not yet match that description. The principle points Deshawn to a different starting place: new patterns are best tried in MCP extensions first. If his pattern proves valuable and works across multiple implementations, it becomes the kind of convention that MCP codifies.